A pull request for a chess-commentary generator swaps one Claude model for another. The reviewer asks whether the README line "Anthropic doesn't keep our prompts or the commentary" stays true after the merge.

By default, Anthropic does not retain conversation content on the Claude API, meaning the customer's prompts and Claude's outputs. That default has an exception: the models Anthropic designates as Covered Models. Using one of them requires 30-day retention, unless the organization qualifies to use Covered Models with zero data retention (ZDR).

Two checks settle the review. First, is the new model a Covered Model? If it isn't, this exception does not apply. Second, if it is, does the organization qualify to use it with zero data retention? When it does not, the README should say that conversation content is retained for 30 days.